**Reading a request counter built on Anthropic SDK middleware**

A counter written as SDK middleware increments whenever a request passes through it on the way to the HTTP client. Two readings from such a counter often puzzle operators, and both follow from the limits of what middleware does.

*Reading one: an agent worked for a long time, and the counter barely moved.* The service uses Managed Agents. Middleware intercepts the service's own SDK calls to the Managed Agents API, so those are counted. Inside its loop the agent makes model calls of its own, and these never reach the middleware. The counter measures how often the service contacted the API and says nothing about how many model calls the agent made. No middleware can record or alter those inner calls. Keep in mind as well that middleware support for Managed Agents is a beta, offered for all models on the Claude API, Claude Platform on AWS, and Claude Models on Google Cloud (Anthropic managed).

*Reading two: a response carried `stop_reason: "refusal"`, and no request to a fallback model was counted.* That stop reason means Claude declined the request. The SDK includes a refusal-fallback middleware that resends such a request to a fallback model, but it runs only when registered, and it applies to requests sent through `client.beta.messages` (the Python spelling). Confirm both conditions first. Then check whether the call was streamed, because a streaming request can get the refusal back with no resend. Last, look at the counter's position: a resent request reaches only middleware registered after the refusal-fallback middleware, so a counter placed before it misses the resend.